**The full viewer's `report.html`**

`build-report.mjs`, known as the full viewer, generates `report.html` for the claude-api skill's `/claude-api hillclimb` loop, which iterates on a Claude app against a fixed eval. The file is self-contained and lands in the flow directory, `.claude/hillclimb/<flow>/`. Four things appear in it: an exec-summary table, trend charts, a side-by-side comparison of transcripts, and the diff for each round's change. The viewer is used when it is on disk; otherwise the lite builder runs.